The workspace picker in the Claude Console's sidebar determines which MCP tunnels you can choose for a new Claude Managed Agents agent, so select the workspace that holds your tunnel first. In the Create session dialog box, click **MCP server** under **MCP servers**, open **Select a server** on the card that appears, and pick the tunnel from the top of the list. That list is limited to tunnels in the selected workspace with an active CA certificate. MCP tunnels on Claude Platform are in research preview.